**Where a retailer's AI transformation begins**

Before a retail company can transform itself with AI across the whole enterprise, it needs to get its merchandising, marketing, operations and technology teams aligned, and it needs governance frameworks for customer data privacy and for brand standards. Anthropic describes this work as proactive organizational groundwork and places it at the start of its Enterprise AI Transformation Guide for Retail, under Step 1, titled "Lay the foundation."